A user waiting on a commerce agent can be given something to read long before the final answer is ready. One way is to display a brief line in plain language for every step of context gathering, such as "finding hotels near the water," drawn either from arguments the tool already has (a search query, for instance) or from an extra `user_facing_message` parameter that the model fills in. Harness changes of this kind leave total time roughly unchanged with an identical agent, tools and prompt, while shifting when something first appears on screen. Anthropic's commerce agents guide calls the technique "show the work."